**Running a sub-agent at a requested effort level**

A Claude Code user who wants a sub-agent to work at a particular effort level can ask Claude for that level, and Claude passes it along when it starts the sub-agent. This became possible in version 2.1.292, released October 6, 2026. The mechanism was a new parameter on the Agent tool, named `effort`.